"AI capabilities and limitations" is an entry in Claude Academy's "How AI works" collection, placed in the part called "Capabilities and limitations." Its goal is to build an accurate mental model of what large language models can and cannot do. Five topics make up its coverage: next-token prediction, knowledge, working memory, steerability, and context limits.